A help desk technician, Dele, gets two tickets about Claude Code on Windows. Both users moved their Git folder and left an old path in `CLAUDE_CODE_GIT_BASH_PATH`, the Windows-only variable that points Claude Code at the Git Bash executable. On one machine Claude Code quits at launch, and on the other it starts.

The installed version explains the difference. Before v2.1.219, Claude Code exited at startup when that path didn't exist. Those versions also used any existing file at the path as the shell, with no check that it was bash or sh.

From v2.1.219, a missing path or a file not named `bash.exe`, `sh.exe`, `bash` or `sh` makes Claude Code ignore the variable, auto-detect Git Bash and log a warning visible with `--debug`. On the older machine, Dele corrects the variable to the real location of `bash.exe`.